**What to do with the version ID kept from a blocked upload**

Keeping the ID of an uploaded plugin version lets a later pipeline run look at its content scan again without uploading anything. There is no outage to race against, since the pinned plugin goes on serving its current version to members. Newer uploads remain possible in the meantime, and once one of them has been promoted, the older version's scan no longer needs watching. This is how Claude Platform's Plugins API release pipeline treats a new build that its scan blocks, with the recheck starting at **Check the new version's scan**.